**My agent works fine at first, but I'm worried about long runs filling up the context. Is there somewhere that teaches how to handle that?**

Yes. The Claude Academy course on giving Claude the right context addresses this problem. By the end of it, you can keep an agent going through many turns without running out of room in Claude's context window, the limited space that holds the conversation and the documents you send. Your worry is well founded, since each turn of a growing conversation adds more tokens.

The lessons use the Messages API, where you write each request and the agent loop yourself. Its agent lessons assume that you already know tool calls and the agent loop, which the Claude Platform 101 course teaches.